Getting an updated model, three cases, an assumptions log and a leadership memo from Claude takes a single request:

```
Pull the latest actuals into the driver model, extend it through the next four quarters, and run base, upside, and downside scenarios. For each scenario list the assumptions you changed and by how much, then write a one-page memo explaining what drives the difference between them in plain English for the leadership review.
```

That wording is the prompt Claude Academy recommends for its forecast scenarios use case.